**Q: For paging through Sentry results, I've just been taking the "next" URL from the response headers and calling it unchanged. Is that the intended way?**

It is. Every list endpoint in the Sentry REST API uses cursor pagination and returns a `Link` response header. The sentry-api skill's reference in Anthropic's claude-tag-plugins repository gives this instruction: "Don't hand-construct cursors; follow the `rel="next"` URL verbatim."

Several endpoints, such as `GET /api/0/organizations/{org}/issues/` and `GET /api/0/organizations/{org}/releases/`, list a `cursor` parameter, but you should not build its value yourself. Read the `Link` header, take the URL marked `rel="next"`, and request it exactly as given. The skill's `SKILL.md` file covers the mechanics under Pagination.